**Reading a Files API 404 response body**

`not_found_error` is the error type inside the Files API's 404 response. The message quotes the `file_id` that was requested, and the body includes a `request_id`:

```json
{
  "type": "error",
  "error": {
    "type": "not_found_error",
    "message": "File `file_011CNha8iCJcU1wXNR6q4V8w` not found."
  },
  "request_id": "req_011CQFYcrRp7mCHLDsAYT8Qt"
}
```

The error has two possible causes. Either no file with that ID exists, or the file exists and the caller has no access to it. The response looks the same in both cases.